**Q: Finance screens usually use green for money coming in, so I take it inflows are green in the tres-recon-gaps dashboard too?**

They are blue. The dashboard of the tres-recon-gaps skill (TRES Finance plugin for Claude Code) assigns green to success toasts, the notifications at the bottom-right. Its accent colors are semantic, so each one has a set meaning:

- Blue `#4f8ef7` marks a positive gap or INFLOW.
- Red `#f7614f` marks a negative gap or OUTFLOW.
- Purple `#9d7fea` marks auto-fill actions.
- Amber `#f5a623` marks pending warnings.
- Green `#3ecf8e` marks success toasts.

A blue figure in the gap columns is therefore a positive gap, and a red figure is a negative one.